When Claude Fable 5.2 refuses a request and nothing else is configured, the request just stops. The recommended default for new `claude-fable-5-2` code is therefore to opt in to a server-side handoff to `claude-opus-4-8`. This is a beta feature of the Claude API: it is used on the beta messages call under the header `server-side-fallback-2026-07-01`, and the parameter that lists the backup model is `fallbacks`.